**Two public domains on my allowlist, nothing else. My intranet is safe, right?**

Not from the allowlist alone. With the beta browser toolset in Anthropic's Python and TypeScript SDKs, the URL policy judges only the URL in a `navigate` call. Once an allowed page is open, a redirect or a link Claude clicks can take the browser to:

- private network ranges,
- link-local addresses such as the cloud metadata address `169.254.169.254`,
- loopback (`localhost`, `127.0.0.1`).

Cover that gap in other layers. Intercept requests in your driver, the code that operates the browser, and check each with the same rules as the policy. Put egress rules on the container to block the link-local and private addresses. Rules enforced outside the container can't block loopback.